`claude_code_self_hosted_orchestrator_queue_pending_sessions`, `claude_code_self_hosted_orchestrator_queue_backing_off_sessions` and `claude_code_self_hosted_orchestrator_queue_circuit_broken_sessions` are the three queue gauges of the Claude Code self-hosted orchestrator, the optional process that starts runners as cloud sessions queue. The first counts spawn requests that are claimable right now. The second counts spawn requests in retry backoff after a retryable hook failure. The third counts sessions blocked from spawning. Self-hosted environments, where the orchestrator runs, are in public beta on Team and Enterprise plans.